**Q: Porting jobs to Managed Agents deployments. My old scheduler used `@daily` and `0 0 9 ? * MON-FRI *`. Will those work in `schedule.expression`?**

Neither will. In the Claude API's beta `POST /v1/deployments` endpoint, `schedule.expression` must be a 5-field POSIX cron expression in the order minute, hour, day-of-month, month, day-of-week. Extended syntax isn't supported: no seconds field, no year field, none of the special characters `L`, `W`, `#` or `?`, and no predefined shortcuts like `@daily`. Your weekday 9am job becomes:

```json
"schedule": {"type": "cron", "expression": "0 9 * * 1-5", "timezone": "UTC"}
```

Spell out a daily midnight run as `"0 0 * * *"`. Day-of-week ranges from 0 to 7, and both 0 and 7 mean Sunday, so check that numbering when you convert.